**Can we make Cowork look like it belongs to our company, or is everyone stuck with the generic home screen?**

You can brand it. Claude Cowork shows your organization's branding, and that includes a redesigned home screen tailored to your team. Branding is configured by an owner of a Team or Enterprise organization, and the place to set it is **Organization settings**. If you're a member without the owner role, ask one of your organization's owners to make the change there.